**The triage step of the vulnerability detection agent**

Triage in the Claude Cookbook vulnerability detection agent is a fresh `query()` call in the Python Claude Agent SDK. It re-reads the code, verifies each raw finding against the actual lines, collapses duplicates by root cause, and derives severity from reachability across the trust boundaries in the threat model.

```python
TRIAGE_PROMPT = f"""\
Triage these findings against the source in this directory and the threat model
below. For each: verify it is real (cite the line), derive severity from
reachability across the trust boundaries in the threat model, and collapse
duplicates by root cause.

## Threat model
{threat_model}
## Raw findings
{findings_text}
"""
```

`findings_text` is the find step's output.